Hannah manages a small engineering team and has to estimate the work of wrapping Zoom's chat features in an internal library. She first needs to know how large the interface is and where most of the calls are concentrated.

The Team Chat reference in the Zoom plugin (anthropics/knowledge-work-plugins) gives the totals for the Zoom Team Chat API: 107 endpoint operations across 69 path templates, sorted into 16 tags. A tag is a named category of operations. Operations outnumber paths because one path, such as `/chat/channels/{channelId}`, can accept several methods.

The four largest tags are:

- Chat Channels: 16 operations
- Chat Channels (Account-level): 16 operations
- Chat Messages: 15 operations
- Shared Spaces: 13 operations

Together those four hold 60 of the 107 operations, more than half of what Hannah's library would wrap.